**Troubleshooting "Workflow validation failed"**

The "Workflow validation failed" error, seen when Claude Code runs in GitHub Actions and typically tied to reusable workflows, is handled in these steps:

1. Check that your workflow syntax is correct.
2. Check that all required parameters are passed.
3. If the error persists, file an issue at github.com/anthropics/claude-code-action and include your workflow configuration.